A platform team at a mobile game studio has outgrown the Claude Code charts in the Claude Console. They want finer numbers on how their programmers use Claude Code, and someone has proposed setting up the OpenTelemetry integration, but nobody has time to take on that project before the next release.

The Claude Code Analytics API sits between those two options. It provides more detail than the basic Analytics dashboard in the Claude Console (`platform.claude.com/spending/claude-code`), and it avoids the complexity of the OpenTelemetry integration. The studio sends an HTTP request to `/v1/organizations/usage_report/claude_code` on `https://api.anthropic.com`, authenticated with Admin API credentials such as a Console Admin API key, and receives daily aggregated metrics for the date it names in `starting_at`. Those records cover sessions, lines of code, commits, pull requests, tool usage, tokens and estimated costs.